Finding an older chat or an artifact in Claude's new look starts with one question: does the chat belong to a project? If so, go to Projects in the sidebar and open that project. Otherwise, use the day-by-day view of chats and artifacts called Library, where choosing Type > Artifacts > All types brings up artifacts. This layout is in beta for Claude on the web and Claude Desktop and reaches Free, Pro, Max and Ultra accounts gradually.